**How to handle inbound leads with /speed-to-lead**

The `/speed-to-lead` workflow in Anthropic's Claude for Small Business answers new inquiries, including those that come in after hours.

1. **Start it.** Ask Claude to "answer new leads as they come in" or type `/speed-to-lead`. It is a standing workflow, and you set its schedule.
2. **Connect your tools.** A connector links Claude to an app you already use. Fifteen work here: Apollo, Clay, Emergent, Gmail, Google Calendar, HubSpot, Intuit Mailchimp, Microsoft 365, monday.com, Notion, RingCentral, Salesforce, Trello, Zoho CRM, and Zoom.
3. **Decide how much it does alone.** For each inquiry from your website, email, or chat, Claude qualifies the lead, writes a reply containing two real openings from your calendar, and records it in your CRM, the system that holds customer records. If you let the workflow run on its own, a night-time inquiry can be booked by morning. If you do not, the reply is held until you approve it.
4. **Or work by hand.** You can forward an inquiry to Claude, receive a drafted reply, and send it yourself. Claude then keeps your leads in a spreadsheet CRM.

Partner statements in Anthropic's announcement describe related tools. The one about HubSpot says every new lead gets answered, followed up, and logged to the CRM. The one about Clay concerns outbound work: Clay finds prospects, scores them against your best customers, and tells you what to lead with, while "the owner decides who hears from them." According to the statement about Zapier, owners can use it to connect apps they already use, including ones that lack a native connector.